**Suppose the agent calls a custom tool and nothing on my side implements it. I'd expect some "unknown tool" error right away. Is that what happens?**

No. In a Claude Managed Agents session on a self-hosted sandbox (beta), a custom tool has to be served by a worker or a client. When neither serves the tool that the agent called, the call never returns, and the session sits `idle` with the stop reason `requires_action`.

The remedy is to have a worker or a client serve that tool. Keep in mind that the same `idle` and `requires_action` combination also appears when a call needs your tool confirmation, so the stop reason alone doesn't tell you which case you have. Check both.